When a shop closes its account, an e-commerce copywriting service cuts all its Claude links in one call. For one shop the call is refused, although the parameters match those that work for everyone else.

In Claude Platform OAuth, a Beta Service, sending `user_profile_id` to `https://auth.claude.com/v1/oauth/revoke` ends all of your app's connections on that user profile. If the profile has too many connections for one request, the endpoint returns `invalid_request`. That refusal doesn't mean nothing changed: the request might have ended some connections.

To finish, the service sends a separate revocation request for each remaining `connection_id`, the `ocon_` ID that the `authorization_code` grant returns. Storing that ID at the code exchange makes this possible, as a refresh doesn't return it. A connection that already ended yields HTTP 200 with an empty `revoked_connection_ids` list.